**Q: Validation error from the Claude API after I put prompt cache control on a block inside `tool_result.content`. Where should it go?**

Put it on the parent block. Since May 1, 2025, cache control (the setting used for prompt caching) must be specified directly in the parent `content` block of `tool_result` and `document.source`.

One nested position is tolerated for backward compatibility. If the API detects cache control on the last block in `tool_result.content` or `document.source.content`, it automatically applies it to the parent block instead. Cache control on any other block within those two produces a validation error. In a tool result with three inner blocks, for example, marking the third is moved up to the parent, while marking the first or second fails.